The `boto3` client for `bedrock-runtime` is the first piece of the Python setup for tool use in the Claude with Amazon Bedrock course. The course's notebook cells create that client and then define three helper functions: `add_user_message`, `add_assistant_message` and `chat`. This setup accompanies the tool functions, the plain Python functions written for Claude to call.